Hana is wiring a schema validator into her company's tool gateway. She has to decide which pointers inside a tool's definition the validator may follow on its own and which it must leave alone.

Model Context Protocol (MCP) proposal SEP-2106 (Final, created 2026-01-06) draws the line for `$ref`, the JSON Schema keyword that refers to another schema. Implementations MUST NOT automatically dereference a `$ref` that resolves to a network URI. That covers anything other than a same-document JSON Pointer or an internal `$anchor`. "Automatically" means as part of normal validation or schema processing, without explicit operator action.

```json
{ "$ref": "#/$defs/Foo" }
```

This reference stays in the document and can be resolved. One pointing at `https://example.com/foo.json` cannot be fetched during ordinary processing, since a malicious tool definition could otherwise send the host to arbitrary URLs.